**I assumed a typo in a `--config` key would make `claude plugin install` fail. It said installed, so my value was saved, right?**

Not necessarily. Claude Code completes the install even when a `--config` key isn't one of the `userConfig` options declared in the plugin's manifest, but it doesn't apply that value. Look for this warning in the output:

```text
⚠ Installed, but --config not applied: --config key "<key>" isn't declared in this plugin's userConfig.
```

After the warning, the command lists the keys the plugin really does declare, so compare your spelling with that list. You end up with an installed plugin and an unapplied value. To set the correct option, you can run `/plugin configure <plugin>@<marketplace>` in a Claude Code session.